**When to keep thinking disabled on Haiku 5.5**

Haiku 5.5's `thinking: {"type": "disabled"}` setting on the Claude API removes the reasoning the model writes around its answers and tool calls, and works at `high` effort or below. The Claude Cookbook recommends leaving it off only if your own eval shows accuracy holding. In its claims-agent test, published November 2, 2026, the speed gained this way cost roughly one answer in four.